One shared environment template feeds every service at a furniture retailer. Its product-description writer gets an identity token from a file, while its review summarizer fetches the token in code. The developer maintaining the template has to decide which settings are common.

Both services use Workload Identity Federation with Idira Secure Workload Access (SWA), trading a JWT-SVID (a short-lived identity token) for an Anthropic access token. Four variables point the Anthropic SDK at the federation rule in either setup, so both services need them:

- `ANTHROPIC_FEDERATION_RULE_ID`
- `ANTHROPIC_ORGANIZATION_ID`
- `ANTHROPIC_SERVICE_ACCOUNT_ID`
- `ANTHROPIC_WORKSPACE_ID`

The description writer relies on spiffe-helper, the tool that keeps a current JWT-SVID in a file, so it alone gets a fifth variable: `ANTHROPIC_IDENTITY_TOKEN_FILE`, set to `/run/swa-agent/anthropic/token`. The review summarizer uses a token provider function and doesn't set it.